Analyzing the results of a Remesh research conversation from Claude draws on tools whose names all start with get. Statistics appear in `get_quantitative_stats` and `get_crosstab_participant_stats`, and correlation in `get_correlation_matrix`. The list continues with `get_relevant_responses_and_poll_results`, `get_relevant_insights` and `get_analysis_result`. These six are analysis tools of the Remesh connector, which links a user's Remesh workspace to Claude.